Labeling speakers in a group chat through a per-message field, say one `user` message marked "Ana" and another marked "Raj", does not work when OpenAI SDK code reaches Claude through the OpenAI SDK compatibility layer. The label is disregarded on `user` messages, and likewise on `system`, `developer` and `tool` messages. A `function` message must include it, but what it holds makes no difference. The field in question is `name`.